**Q: I assumed I could set `block_ms=5000` for a five-second wait on the Managed Agents work poller. Also, what do the reclaim and drain options do?**

A value of 5000 is out of range. On the Claude Managed Agents work poller, which claims work for self-hosted environments (`client.beta.environments.work.poller` in Python), `block_ms` takes a number from 1 to 999. Pass `None` when you want non-blocking polls.

`reclaim_older_than_ms` handles failed workers: it re-claims items that were leased to a worker that has since died, so they can be picked up again.

`drain` decides when the loop ends. With `drain=True`, the poller stops as soon as the queue is empty. A webhook-triggered orchestrator can combine them as `block_ms=None, reclaim_older_than_ms=2000, drain=True`.